A veteran estimator remembers running the same part number before and is ready to lean on the old price. The match may be weaker than it looks. For each comparable, meaning an earlier job used as a check on a new price, the quote-build skill in Claude for Manufacturing has Claude show what made it comparable and how the new job differs. The skill's position is that a comparable presented without its differences is misleading. Its example is the same part at half the quantity, with a different finish and a material market eighteen months older, which is not the same job. The estimator needs those four facts to weigh how much the old price says about the new work.